Rephrasing a piece of writing, correcting it, and controlling formality and tone are tasks that a Claude user can carry out from chat with a translation plugin from the Claude marketplace. The plugin offering them is DeepL, whose listing names these abilities in addition to translating text and documents, so its scope is wider than translation alone.